A question whose answer is already available from context does not belong among a spec's open questions. That list is reserved for matters that remain truly unresolved and need an answer before or during implementation. This rule for keeping open questions genuinely open is one of the tips in write-spec, the skill for feature specs and product requirements documents in Anthropic's product-management plugin.